**Setup of the mid-conversation cache-duration test**

Anthropic's mid-conversation cache-duration test, run October 21, 2026, checked what happens when a conversation switches between the 5-minute and 1-hour prompt cache. It used the Messages API with Claude Fable 5.1, Claude Opus 5.5, Claude Sonnet 5.5 and Claude Haiku 5.5. Each conversation had a cache breakpoint on the system prompt, plus automatic caching or an explicit breakpoint on the last block. Requests carried no tools and used adaptive thinking at `high` effort. Conversations held about 5,000 or 100,000 tokens of filler text, with fixed one-word assistant turns and no thinking blocks.